**How large is the prompt that a model switch re-sends?**

After a model change in Claude Code, the next request carries the conversation as its prompt. The size of that prompt is taken from the main conversation's most recent response: input, cache read, cache creation and output tokens, summed into one number. With no response yet, the sum is `0`. A hook can read this total before the switch is applied by registering for the PreModelSwitch event (Claude Code v2.1.251 onward) and looking at the numeric `context_tokens` field of its JSON input.